Does the prompt actually depend on the value that keeps changing? That question starts the cleanup when dynamic content is silently invalidating a Claude API prompt cache. Content that isn't load-bearing, perhaps a leftover request ID, can be deleted. Content that varies only through its serialization can be made deterministic. Content that is needed and truly changes, such as a timestamp, gets relocated so that it follows the final `cache_control` breakpoint.